# Test specification: a Python helper that cancels and waits

**Component:** a helper for the Claude Message Batches API that stops a Message Batch (an asynchronous group of Messages requests) while it is processing.

```python
import time
import anthropic

client = anthropic.Anthropic()

def cancel_and_wait(batch_id):
    message_batch = client.messages.batches.cancel(batch_id)
    print(message_batch.processing_status)
    while True:
        message_batch = client.messages.batches.retrieve(batch_id)
        if message_batch.processing_status == "ended":
            return message_batch
        time.sleep(60)

cancel_and_wait("msgbatch_01HkcTjaV5uDC8jWR4ZsDV8d")
```

**Case 1: the first response is transitional.** Stub the cancel call to return `processing_status` of `canceling`, the value a batch has immediately after cancellation. The helper must keep going, since the cancellation is not yet final.

**Case 2: counters lag the call.** Give the stub `request_counts` of `processing: 2` and 0 for `succeeded`, `errored`, `canceled` and `expired`, as in the sample cancel response. The helper must not report failure because `canceled` is 0. Those requests have not been counted as canceled at that point.

**Case 3: the exit condition is `ended`.** Have retrieval return `canceling` twice and then `ended`. The helper returns on the third poll. A canceled batch reaches the same final status as one that finishes normally, so the ordinary polling loop needs no extra branch.

**Case 4: results may be mixed.** Feed the downstream reader some `succeeded` results and some `canceled` ones. A canceled batch might hold partial results for requests processed before the cancellation, and the reader must keep them, matching each by `custom_id`. The `canceled` type means the request never reached the model and is not billed.